A subtitle-timing service runs on several clouds and keeps a spreadsheet of where its fixed reasoning allowance is accepted. One column needs filling in: which models take `thinking.type: "enabled"` with `budget_tokens`?

This setting is extended thinking, a legacy feature. It is supported on `claude-mythos-preview`, `claude-haiku-4-5-20251001`, `claude-opus-4-5-20251101`, `claude-opus-4-6` and `claude-sonnet-4-6`, and it is deprecated on the two 4.6 models.

The model list differs by platform. The Claude API has all five. Amazon Bedrock and Microsoft Foundry hosted on Azure offer it for Claude Haiku 4.5. Amazon Bedrock (bedrock-runtime), Claude Platform on AWS, Claude Models on Google Cloud (Anthropic managed and Google managed) and Microsoft Foundry hosted on Anthropic offer it for Claude Opus 4.5 and Claude Haiku 4.5, and in deprecated status for Claude Opus 4.6 and Claude Sonnet 4.6. Claude 4.7 and later reject it with a 400 error.